**Workflow prompts of the Automox MCP server**

The Automox MCP (Model Context Protocol) server, which connects Claude to an Automox environment, includes 6 workflow prompts. Their names are `audit_policy`, `investigate_device`, `onboard_group`, `patch_tuesday`, `security_posture` and `triage_failure`. The Claude marketplace listing counts these prompts separately from the server's 133 MCP tools and its 14 MCP resources, and it names all six of them.